**Filling in an eligibility column for Claude features**

*I maintain a table of Claude API features with two yes/no columns: zero data retention and HIPAA. What goes in the batch processing row?*

Put "no" in both columns. Batch processing, which the Message Batches API provides at `/v1/messages/batches`, has the status "Not eligible" for zero data retention (ZDR) and the status "Not eligible" for HIPAA.

The practical reading is that any workload bound by either requirement is a poor match for batches and should not be sent to that endpoint. If your table has a notes field, add that batch request and response data is stored for up to 29 days after the batch is created, since asynchronous processing needs server-side storage.